**Q: Can one Claude API call in Python give me both the response headers and the normal message object, or do I send the request twice?**

A: One request is enough. Make it with `client.messages.with_raw_response.create(...)`, the Anthropic Python SDK's way of exposing raw headers and other response metadata. Then call `parse()` on the result. It returns the `Message` object that `client.messages.create()` would have returned.

```python
import anthropic

client = anthropic.Anthropic()
raw = client.messages.with_raw_response.create(
    model="claude-opus-5-6",
    max_tokens=1024,
    messages=[{"role": "user", "content": "Hello"}],
)
request_id = raw.headers.get("request-id")
message = raw.parse()

for block in message.content:
    if block.type == "text":
        print(block.text)
```

After `raw.parse()`, any function that already accepts a `Message` can take this one unchanged, and helpers such as `message.to_dict()` are available on it.